Reading or updating the location structure for Zoom Rooms takes a fixed path with no location ID in it. Under the Zoom Rooms API base URL `https://api.zoom.us/v2`, the read is a `GET` and the update is a `PUT`:

```
GET /rooms/locations/structure
PUT /rooms/locations/structure
```

The rest-api skill of the Zoom plugin for Claude records the read in `rooms.md` as `getZRLocationStructure` and the update as `updateZoomRoomsLocationStructure`.